The gotchas reference (`reference/gotchas.md`) of the `crm-autopilot` skill is a list of the edge cases where that skill is most likely to produce bad CRM (customer relationship management) data. The skill belongs to Anthropic's small-business plugin in the anthropics/knowledge-work-plugins repository on GitHub. Every entry follows a Good / Bad pattern: it explains why the case matters, shows a response that goes wrong, and shows the response the skill wants from Claude instead.